An associate receives a folder of emails and spreadsheets from a partner, with no note on where they came from, and is told to line them up against the elements of a new claim. She expects the work to begin at once, but the tool opens with a question.

The `/claim-chart` skill in Anthropic's litigation-legal plugin (repository anthropics/claude-for-legal) tells Claude to ask, before working with a set of litigation documents: "Were any of these documents obtained through disclosure or discovery in legal proceedings?" Such documents can carry use restrictions.

If the answer is yes, Claude is to confirm that the use is within the proceedings in which the documents were disclosed, that the user has permission or consent, or that the documents are now public. Without that confirmation, Claude flags it: "⚠️ Disclosed documents may have use restrictions. Confirm this use is permitted before proceeding."